**If I force a sign-out from our Claude Enterprise org, that only touches their work sessions and locks them out until we say otherwise, correct?**

Both assumptions are wrong. The Claude Enterprise Admin API's beta endpoint `POST /v1/organizations/users/{user_id}/sign_out` reaches the person's whole Claude account. Sessions they have in other organizations end as well, and so do sessions on an individual plan.

It isn't a lockout either. The member keeps their seat and their role in your organization, and nothing in the request stops them from signing in again right away. If your goal is to keep the person out, remove them from the organization or, where your organization requires single sign-on, disable their account in your identity provider.